**What's the Cove Sidebar?**

The Cove Sidebar is a browser extension from Cove, the company whose visual workspace lets users collaborate with an AI built on Claude models. It allows users to tap into Claude's reasoning ability alongside their existing workflows. According to the Cove customer case study on claude.com, the extension makes use of Claude's large context window, which is the amount of content a model can take in at once. Cove co-founder and engineering lead Mike Chu named that same context window as one of Claude's key differentiators.